**Shortening session startup for a large repository**

Cloning can dominate the time a Claude Code cloud session takes to start when the repository is large. In self-hosted environments (public beta, Team and Enterprise plans), the runner that you deploy already holds a single canonical clone of each repository at `<base-dir>/<repo-owner>/<repo>` and reuses it from session to session, provided it has no `checkout` hook. Here `<base-dir>` is the runner's base directory. If you put a clone of your own at that location, the runner avoids the cold clone. This arrangement is called a pre-warmed checkout.